**Python example for catching a refusal while streaming from Claude?**

I use the Anthropic Python SDK with Claude Opus 5.6 and keep a `messages` list. How do I keep it clean if a safety classifier stops the response?

**Answer:** Stream as usual, fetch the final message, and branch on `stop_reason`:

```python
import anthropic

client = anthropic.Anthropic()
messages: list[anthropic.types.MessageParam] = [
    {"role": "user", "content": "How do I prevent buffer overflows in C?"}
]

with client.messages.stream(
    model="claude-opus-5-6",
    max_tokens=1024,
    messages=messages,
) as stream:
    for text in stream.text_stream:
        print(text, end="", flush=True)
    response = stream.get_final_message()

if response.stop_reason == "refusal":
    messages.pop()
    print("\n[This response was stopped. Try rephrasing your message.]")
else:
    messages.append({"role": "assistant", "content": response.content})
```

On a refusal, `messages.pop()` drops the user message that was declined, the partial reply is never stored, and the user sees a notice. Any other stop reason appends the assistant's content to the history.